A podcast network's show-notes tool is leaving its own Amazon S3 bucket. The developer wrote a minimal update that changes only the storage setting and wonders whether it will be accepted.

It might not be. For customer-owned storage under Enterprise Frontier Safeguards (EFS, a Claude Platform beta), Anthropic might refuse a detach that leaves Anthropic Human Review off. The same Admin API request can set `inference_data_privacy.human_review` to type `enabled`, which turns that review back on. In Python:

```python
client = anthropic.Anthropic()

workspace = client.beta.organization.workspaces.update(
    "wrkspc_01JwQvzr7rXLA5AGx3HKfFUJ",
    inference_data_privacy={
        "safeguards_storage": {"type": "internal"},
        "human_review": {"type": "enabled"},
    },
    betas=["efs-2026-10-01"],
)

privacy = workspace.inference_data_privacy
if privacy and privacy.safeguards_storage:
    print(f"safeguards_storage: {privacy.safeguards_storage.type}")
```

This request takes the workspace off EFS. An organization policy that requires customer-owned storage or requires the review to be off blocks it with `workspace_policy_violation` for a workspace that keeps Sealed Safety Data.